A product manager for a library-catalog app sketches a settings screen with "add repo" and "remove repo" buttons beside an ongoing agent conversation. The developer has to decide what those buttons should do behind the scenes.

On Claude Managed Agents (beta, header `managed-agents-2026-04-01`), both buttons must start a new session. A GitHub repository that is mounted, meaning cloned into the session's sandbox, remains attached for as long as that session lives. Changing the set of repositories requires creating another session with the wanted `github_repository` entries in its `resources` array, which in Python is done with `client.beta.sessions.create`.

Two facts soften the cost. GitHub repositories are cached, so later sessions that reuse a repository start faster. A changed token alone also needs no restart, since authorization tokens can be rotated on a running session.